A daughter choosing an agency for her father asks what would happen if something went wrong on a weekend and the person on call did not answer.

A scenario in Anthropic's case study on Zingage, whose Claude-powered agents coordinate home care, shows one such evening. An elderly patient fell at home on a Saturday. Emergency medical services (EMS) responded and cleared her, and she refused hospital transport. Zingage first escalated to the on-call administrator. When no response came, it made a judgment call: a fall requiring EMS, with an elderly patient home alone, warranted notifying the patient's son. Zingage then coordinated a wellness check, updated the family and documented every step. The case took fifty-six minutes, with zero human administrator involvement.